**Designing a new chat backend on Claude Fable 5.2 that owns its own history. What rules keep thinking blocks valid?**

Claude Fable 5.2 runs a prefix check: a request that sends a `thinking` block back gets a 400 error if the `system` prompt, `tools`, or earlier messages changed. When your code builds the `messages` array, four habits keep it passing:

1. Keep history append-only.
2. Freeze `system` and `tools` for the session.
3. Deliver instruction and tool changes through mid-conversation system messages, on platforms where they're available.
4. Trim context with server-side compaction or context editing instead of cutting old turns yourself.

Test your code for prefix check failures against `claude-fable-5-2` before you send production traffic to it.